**If I don't pass any key when creating the Anthropic client, where does it get one? I have several env vars set.**

In the Claude API SDKs for API version `2026-10-21`, the C# v13 and Go v2 clients, and `fromEnv()` in Java v3, check these places in order and stop at the first match:

1. `ANTHROPIC_API_KEY`
2. `ANTHROPIC_AUTH_TOKEN`
3. `ANTHROPIC_PROFILE`
4. The workload identity federation variables
5. The active profile on disk

Only that one credential is used. With both `ANTHROPIC_API_KEY` and `ANTHROPIC_AUTH_TOKEN` set, the API key wins and you get a single warning. C# writes it to stderr, Java writes it to `System.err`, and Go logs it. This lookup applies only when your code passes no credential.